**Q: I define structured outputs in Java by passing a class. I thought that meant I couldn't set any other output options on the same request. Is there a way around that?**

There is a class built for this. Anthropic Java SDK 2.54.0 (2026-08-13) added `StructuredOutputConfig`, a client feature for combining `Class<T>` structured outputs with other output options. `Class<T>` structured outputs are the style you describe, where a Java class is passed to define the output. With `StructuredOutputConfig`, you keep the class-based definition and use other output options alongside it. Make sure that your build depends on version 2.54.0 or later, since earlier versions of the Java SDK do not include `StructuredOutputConfig`.